Twenty tools, every one with a name that starts with `get_`, make up the tool list of a Claude marketplace integration for financial accounts. Among them are `get_account_features` and `get_user_accounts`, and no listed name uses any other prefix. The integration is OnePay, through which a user gets answers about their OnePay accounts from Claude.